**`message` and reply instructions in compliance review notices**

The `message` field of a compliance review notice holds the notice's text, and for some kinds of notice it also holds reply instructions. When the notice's `kind` has the type `question`, `message` explains how to reply. When the type is `warning` or `action_taken`, `message` explains how to reply if the notice needs an answer. Notices come from `GET /v1/compliance/review/notices` in the Claude API's beta Compliance API.